Training a demand-forecast model for a grocery chain takes about 30 hours on an external MCP server. The developer starts it from an agent, and a day later the call comes back with an error while the training cluster still shows activity.

This is the MCP Task time limit in Claude Managed Agents (beta, header `managed-agents-2026-04-01`). An MCP Task is a call that an MCP server runs as a long job in a session with async tools, and such a call can stay open for up to 24 hours. At that limit, Anthropic's server closes the call with an error result. It sends no cancel request to the MCP server, so the training might still complete there.

A 30-hour job doesn't fit in one call. After the error, the developer should check the MCP server's side before treating the work as stopped.